**Getting a machine-readable result when adding a Claude Code marketplace**

A script that adds a plugin marketplace can read the outcome as structured data. On Claude Code v2.1.287 or later, passing `--json` to `claude plugin marketplace add` makes the final line of stdout a single JSON object holding the success status and the command's message. One exception applies: adding a claude.ai-hosted marketplace with `--claudeai` is unaffected by `--json`.

```bash
claude plugin marketplace add <source> --json
```